**`GoogleCloudBackend.builder().fromEnv()` and its C# and Rust counterparts**

`GoogleCloudBackend.builder().fromEnv()` is where the Java SDK accepts `.project()` and `.workspaceId()` for Claude Models on Google Cloud (Anthropic managed). Values set there win over the project ID and workspace ID in the environment. C# does the same through `Project` and `WorkspaceId` on `GoogleCloudClientOptions`, and Rust through `.project()` and `.workspace_id()` on `google_cloud::ClientBuilder::from_env()`. All three clients are in beta.

```java
GoogleCloudBackend.builder().fromEnv()
    .project("my-project")
    .workspaceId("wrkspc_...")
```